A fantasy football advisor has league rules that stay fixed all season, player statistics refreshed daily, and a chat that grows by the minute. Its developer does not want the morning refresh to discard reuse of the rules.

Claude prompt caching permits up to 4 breakpoints, which suits sections that change at different frequencies, such as rarely changing tools beside daily context. Multiple breakpoints also give more control over what gets cached, and they ensure a hit when a growing conversation moves the breakpoint 20 or more blocks past the last write.

```json
{
  "model": "claude-opus-5-6",
  "max_tokens": 1024,
  "system": [
    {
      "type": "text",
      "text": "<league rules>",
      "cache_control": { "type": "ephemeral" }
    },
    {
      "type": "text",
      "text": "<today's statistics>",
      "cache_control": { "type": "ephemeral" }
    }
  ],
  "messages": [{ "role": "user", "content": "Who should I start?" }]
}
```

In this Messages API request, new statistics change only the second hash. Breakpoints themselves add no cost.